**`client.beta.organization.rbac_roles`**

`client.beta.organization.rbac_roles` gives read access to an organization's RBAC (role-based access control) roles in the Anthropic Python SDK, in beta. `retrieve(rbac_role_id)` calls GET /v1/organizations/rbac_roles/{rbac_role_id} and returns a `BetaRBACRole`. `list(**params)` calls GET /v1/organizations/rbac_roles and returns `SyncPageCursor[BetaRBACRole]`. The SDK lists no create, update or delete method for roles.

```python
# client is an SDK client; params holds request parameters
role = client.beta.organization.rbac_roles.retrieve(rbac_role_id)
roles = client.beta.organization.rbac_roles.list(**params)
```